After each meeting, a whiteboard app exports the team's sketch as a PNG and encodes it into a long text string. Its developer now has that string in a Python variable and is unsure which fields to wrap around it so that Claude can turn the sketch into notes.

The Claude API expects a base64 image block. The outer object has `"type": "image"` and a `source`. Inside `source` go three keys: `type` set to `"base64"`, `media_type` naming the image format (`"image/png"` for this export), and `data` holding the base64-encoded string.

```python
import anthropic

client = anthropic.Anthropic()
response = client.messages.create(
    model="claude-opus-5-6",
    max_tokens=16000,
    messages=[{
        "role": "user",
        "content": [
            {"type": "image",
             "source": {"type": "base64",
                        "media_type": "image/png",
                        "data": image_data}},  # the encoded sketch
            {"type": "text", "text": "Turn this sketch into meeting notes."}
        ]
    }]
)
```